**Worked Example: Planning a Day Hike with komoot in Claude**

Suppose a walker is staying in an unfamiliar valley and wants a hike for the next day. The walker has added the komoot connector from the Claude marketplace, where it appears with the line "Discover outdoor routes and highlights". komoot's purpose fits the situation, since it helps people discover outdoor routes and points of interest near any location.

**Asking for routes.** The walker names the valley and asks Claude for hikes nearby. Of the connector's two tools, `find_routes_by_location` is the one whose name matches this request.

**Reading the results.** The connector's results can be displayed as an interactive map or as a carousel widget. According to the marketplace listing, the display includes:

- route details and photos
- distance and elevation
- duration and difficulty
- links to komoot

The walker can weigh duration against the hours available, compare distance and elevation across the options, and check the difficulty before choosing.

**Asking for a place to stop.** Next the walker asks whether there is a mountain hut or a viewpoint in the area. komoot's highlights cover places of this kind, and the connector's second tool, `find_highlights_by_location`, is named for them.

**Continuing on komoot.** Having settled on a hike, the walker can follow one of the links to komoot that accompany the results. The two tools used here, `find_routes_by_location` and `find_highlights_by_location`, are the full set that the komoot connector lists.